**Decision guide: does your Claude application need tool search?**

Client-side tool search gives Claude a `tool_search` tool that returns relevant tool definitions on demand, found by embedding similarity, instead of loading every definition upfront. The Claude Cookbook recipe "Tool search with embeddings" (November 24, 2025) implements it in Python with `claude-sonnet-5-5` and the beta header `advanced-tool-use-2025-11-20`. Four questions, drawn from the situations the recipe lists, help decide whether to consider it.

1. **How many tools are there?** More than 20 specialized tools is the suggested marker, when context usage has also become a concern.
2. **Is the library still growing?** Tool search is worth considering once new tools keep arriving and curating them by hand becomes impractical.
3. **Does the application wrap a large domain-specific API?** Database operations, internal microservices and third-party integrations with hundreds of endpoints are all named as candidates.
4. **Are cost and latency priorities?** If optimizing them matters for the application, that is a reason in its own right.

The expected gain is in the opening context. By the recipe's account, thousands of tokens for 19+ tool definitions are replaced by the one `tool_search` definition, which lowers context usage by 90%+.

One caution applies before committing to the pattern at large size. The recipe's demonstration uses a small set of tools for clarity, and it recommends testing with hundreds or thousands of tools to see how the approach performs at production scale. A team that answered yes to the third question, for example with 300 internal microservice endpoints, should run that test against its real library.